**Google managed and Anthropic-hosted Foundry: a shared roster**

Claude Models on Google Cloud (Google managed) and Microsoft Foundry (hosted on Anthropic) offer adaptive thinking on exactly the same 17 models through the Messages API. The roster breaks down as three Claude Fable models, three Claude Mythos models, six Claude Opus models, four Claude Sonnet models, and one Claude Haiku model. Adaptive thinking means that Claude determines per request whether to reason and how long, without a `budget_tokens` value.